**Exercises: reading Claude Mythos 5.1 prices against other Claude models**

Prices are per million tokens (MTok). Claude Mythos 5.1 requires verification through Anthropic's verification programs.

**Exercise 1.** A service on Claude Mythos 5.1 writes 3M tokens to the prompt cache and reads 80M tokens from it. What does caching cost with each write duration?

*Answer.* Reads cost $0.25 / MTok, which is 2.5% of this model's $10 base input price, so 80M tokens come to $20. Five-minute writes at $12.50 add $37.50, for $57.50 in all. One-hour writes at $20 add $60, for $80.

**Exercise 2.** Price 5M input and 1M output tokens at base rates on four models.

| Model | Input / output | Total |
| :-- | :-- | :-- |
| Claude Mythos 5.1 | $10 / $50 | $100 |
| Claude Fable 5.2 | $8 / $40 | $80 |
| Claude Opus 5.6 | $4 / $20 | $40 |
| Claude Sonnet 5.6 | $2 / $10 | $20 |

**Exercise 3.** Which of the cheaper models matches Claude Mythos 5.1 on context, max output, thinking, default effort and knowledge cutoff?

*Answer.* Claude Fable 5.2 does: 1M context, 128K max output, adaptive thinking always on, `high` default effort and June 2026. Claude Opus 5.6 and Claude Sonnet 5.6 share the first three but default to `medium` and have an October 2026 cutoff.

**Exercise 4.** Where does Claude Haiku 5.5 fit?

*Answer.* It starts from $0.10 / $0.50, with 1M context, 128K max output, adaptive thinking (not listed as always on), `medium` default effort and a June 2026 cutoff.